**I'm new to Anthropic's models and heard Claude Fable 5 is Mythos-class. Does it have any kind of safety checks running on it?**

It does. Claude Fable 5, whose model ID is `claude-fable-5`, runs safety classifiers. Anthropic describes Fable 5 as a Mythos-class model that it has made safe for general use, and at announcement called it the most capable model it had opened to all customers. Its counterpart, Claude Mythos 5 (`claude-mythos-5`), is the same underlying model with safeguards lifted in specific areas, and Anthropic provides that version to Project Glasswing participants.